**Q: Can my MCP server check the client's name and unlock admin tools only for our own app?**

Don't use it that way. The client's identity comes from `"io.modelcontextprotocol/clientInfo"` in a request's `_meta`, and in Model Context Protocol (MCP) version 2026-07-28 that value is self-reported by the client and never verified by the protocol. Servers SHOULD NOT rely on it for security decisions, and they SHOULD NOT change their behavior based on it at all. Its intended uses are display, logging and debugging.

On the client side, the field SHOULD be included on every request unless the client is specifically configured not to send it. It is an `Implementation` object, where `name` and `version` are required and other fields are optional:

```json
"io.modelcontextprotocol/clientInfo": {
  "name": "ExampleClient",
  "version": "1.0.0"
}
```